When SDK code for Claude Managed Agents creates an agent, configures an environment, starts a session, or works with vaults, deployments or deployment runs, the beta header is already taken care of. Those operations live under `client.beta.agents`, `client.beta.environments`, `client.beta.sessions`, `client.beta.vaults`, `client.beta.deployments` and `client.beta.deployment_runs`. For every call in those namespaces, the value that the Anthropic SDK supplies for this beta feature is `managed-agents-2026-04-01`.